`BetaClaudeTagBundleCredentialAuthUpdate` is a type in Anthropic's beta organization API that describes how a Claude Tag Bundle credential authenticates. It is one of these four types:

- `BetaClaudeTagBundleCredentialBearerAuthParam`
- `BetaClaudeTagBundleCredentialBasicAuthParam`
- `BetaClaudeTagBundleCredentialGCPServiceAccountKeyAuthUpdate`
- `BetaClaudeTagBundleCredentialOAuth2JWTBearerAuthUpdate`

The bearer and basic type names end in `Param`, while the other two end in `Update`.